**I'm pretty new to mapping. If I add the Mapbox connector to Claude, what do I actually do, and what can it work out for me?**

You describe what you want in plain language, whether that is a map, a dashboard or a location app, and Claude builds it using live Mapbox data. The connector's listing in the Claude marketplace gives a range of tasks it covers. Claude can find addresses and plan driving routes. It can also calculate travel times and produce reachability areas, meaning the zone you can reach within a given travel time. A request for a map of everywhere reachable within a set drive from one address, for instance, combines address finding with a reachability area.